Every night a bookkeeping product has an agent categorize the day's receipts. The job runner waits for the conversation to be marked as ended before moving on, and every night it times out, even though the receipts were sorted correctly hours earlier.

The runner is waiting for the wrong status. A Claude Managed Agents (beta) session that completes its work goes `idle`, the status for an agent awaiting input. It does not go `terminated`. That status means the session has ended, which happens for one of two reasons: an unrecoverable error occurred, or the session was archived.

The fix has two parts. The runner should look for `idle` after a successful job, bearing in mind that a session can be `idle` while a workflow run is still open. It should treat a `terminated` session that nobody archived as a failure to investigate.